An on-call engineer spends most of her week chasing errors in old systems and little of it building anything new. She wonders whether AI engineers are aimed at her kind of work at all. Walden Yan, co-founder and CPO of Cognition, addressed it in a Q&A with Anthropic. He said much of software engineering is actually maintenance and fixing bugs, not building new software. Freeing up engineers' time by having Devin, Cognition's AI software engineer, automatically start responding to bugs "would be massively helpful," he said. Yan also reported what Cognition was seeing at the time of the interview: the new Claude models were getting quite good at using third-party MCPs, connections to outside tools, to look at logs and incidents.